Anthropic's Pricing page and Cost Optimization page are the current record of per-model figures for the Claude API, and those figures change with every model release. Fetching both pages is a required step before sizing a saving in the claude-api skill's `cost-optimize` workflow; it is not optional background. The skill's cost guide quotes few per-model numbers for this reason, and wherever a measured figure that it does quote differs from a fetched page, the page wins.